**Q: I'm an assistant secretary. What does the Board & Secretary module of Anthropic's Corporate Counsel Plugin give me?**

The Board & Secretary module of the Corporate Counsel Plugin (`corporate-legal`, in claude-for-legal) has two skills. The board-minutes skill turns meetings detected on the calendar into draft minutes in your house format. The written-consent skill drafts unanimous written consents and has its own command:

```
/corporate-legal:written-consent
```

It runs a precedent search against a consents repository and produces a precedent-matched draft together with a signatory tracker. For major one-off actions, the skill gives a scope warning. Minutes and consents alike are drafts for attorney review.